**Model list for the Resumable Messages beta**

Fourteen models work with Resumable Messages, the beta Claude API feature for continuing a paused response with a resumption token:

- Fable: `claude-fable-5-2`, `claude-fable-5-1`, `claude-fable-5`
- Mythos: `claude-mythos-5-2`, `claude-mythos-5-1`, `claude-mythos-5`
- Opus: `claude-opus-5-6`, `claude-opus-5-5`, `claude-opus-5`, `claude-opus-4-8`
- Sonnet: `claude-sonnet-5-6`, `claude-sonnet-5-5`, `claude-sonnet-5`
- Haiku: `claude-haiku-5-5`

A request that should be able to pause and continue later names one of these model IDs.